An Artifact downloaded as a single file through Anthropic's Compliance API is always offered under the name `{artifact_id}.txt`, regardless of its content, while the stored MIME type appears in `Content-Type`. A ZIP archive is offered as `{artifact_id}.zip` with the type `application/zip`. The name travels in the RFC 5987 header `Content-Disposition: attachment; filename*=utf-8''<name>`, alongside `Cache-Control: no-store, private`. These headers come from `GET /v1/compliance/apps/code/artifacts/{artifact_id}/content`, the Download Code Artifact Content endpoint.